Amara thinks slowly and carefully when she plans her novel, and she often stops mid-thought. Talking to Claude in a café, she finds it keeps jumping in before she has finished. In Claude's voice mode, the default hands-free setting responds to pauses in speech, and background noise can sometimes cause false interruptions. Amara has three remedies. She can pause less between thoughts. She can switch to push-to-talk mode, holding a button while she speaks and releasing it only when she is done, which gives her more control over when Claude listens. Or she can move somewhere quieter than the café. If Claude does cut in during hands-free mode, she can simply start speaking again, and Claude will stop and listen.